Billable code execution features are unavailable to any Claude API request that bills a customer through Linked billing. Linked billing is the beta feature of Claude Platform OAuth that charges a request to a customer's own Claude organization instead of yours. When a request both bills a customer and uses billable code execution, the API refuses it with a 400. Send that request as one that your organization pays for.